The string `"server-side-fallback-2026-07-01"` identifies the Claude API beta for server-side refusal fallbacks, in which a fallback model takes over after a refusal. With the Rust SDK (the `anthropic` crate, in beta), it is the argument to `.add_beta(...)` and is paired with `.fallbacks(BetaFallbacksParam::Default)` on the `MessageCreateParams` from `anthropic::types::beta::messages`. On a platform that lacks server-side fallbacks, the application retries on the fallback model itself.

```rust
let params = MessageCreateParams::new("claude-opus-5-6", [BetaMessageParam::user("Draft a haiku.")], 16000)
    .add_beta("server-side-fallback-2026-07-01")
    .fallbacks(BetaFallbacksParam::Default);
```